Writing up one attacker's campaign has eaten most of a consultant's week, and he wants to know which part of the job could be handed off. Doppel, the platform that defends against phishing and other social engineering, hands off the collection and the pulling together. According to Anthropic's case study on Doppel, a threat intelligence report that took two to four days by hand now takes hours. The reason given is that AI agents, including ones built on Claude, handle the evidence gathering and synthesis. The word "including" matters, since the case study does not say every such agent is built on Claude. Doppel's analysts still write these reports for customers, as one of the tasks the company treats as needing human judgment.